A trustee on an endowment's investment committee asks the staff analyst how she would find steady, well-run companies rather than merely cheap or fast-growing ones. The analyst points to the quality screen in the idea-generation skill, which Anthropic publishes in its anthropics/financial-services repository. It has six criteria: consistent revenue growth over 5 or more years, stable or expanding margins, ROE (return on equity) above 15%, low debt/equity, high free cash flow conversion, and insider ownership above 5%. Three of the criteria carry numbers: the 5+ years of growth, the 15% ROE and the 5% insider stake. The skill gives no figure for what counts as low debt/equity or high conversion. Claude runs this screen when the user chooses quality as the style, and the skill says each result needs fundamental work afterward.